**Q: Am I right that in the regulatory-legal policy-redraft skill, unverified details get flagged in the redlined text itself, not only in the table of changes?**

A: That's correct. Anthropic's `/regulatory-legal:policy-redraft` skill, in the claude-for-legal repository, requires a `[verify]` tag inline on any effective date, threshold, citation or requirement that came from model knowledge or an unverified source. Flagging it only in the change summary isn't enough. The skill also tells Claude to keep the source tags that arrive with the `policy-diff` analysis: `[Federal Register]`, `[web search — verify]`, `[model knowledge — verify]` and `[user provided]`. None of them should be stripped when material moves from the diff into the redraft.